**Argument order when switching from session stream to thread stream**

*I'm passing `session.id` first to the thread streaming method in the Python SDK for Claude Managed Agents, like I do for the session stream. Right?*

Not for threads. The Python SDK has a separate method for each Claude Managed Agents (beta) stream, and the positional argument differs. The session-level method takes the session ID positionally. The thread method takes the thread ID positionally and the session ID as the keyword `session_id`.

```python
# Session-level stream
client.beta.sessions.events.stream(session.id, event_deltas=["agent.message"])

# Session thread stream
client.beta.sessions.threads.events.stream(
    child_thread.id,
    session_id=session.id,
    event_deltas=["agent.message"],
)
```

Both methods accept `event_deltas=["agent.message"]`, which opts that one connection in to live previews of response text. Open either call in a `with ... as stream:` block and iterate over `stream`.